A script may keep authenticating to the Claude API with an API key even after a developer runs `eval` on the output of `ant auth print-credentials --env` from the `ant` CLI. That output supplies `ANTHROPIC_AUTH_TOKEN`, but a token ranks below a key if both are present in the environment. The variable to remove ahead of the `eval` is `ANTHROPIC_API_KEY`.